**A pairing session on a thinking stream**

Two engineers sat over a Python script that streams from `claude-opus-5-6` on the Claude API, with `display` set to `"summarized"` so that a summary of Claude's thinking comes before the answer. This loop sat inside `with client.messages.stream(...) as stream:`.

```python
for event in stream:
    match event.type:
        case "content_block_start":
            print(f"\n[{event.content_block.type}]")
        case "content_block_delta":
            delta = event.delta
            match delta.type:
                case "thinking_delta":
                    print(delta.thinking, end="", flush=True)
                case "text_delta":
                    print(delta.text, end="", flush=True)
```

**Ines:** Where do the bracketed labels come from? Neither word is typed into the print call.

**Tomas:** From `event.content_block.type`. When the thinking block opens you get `[thinking]` with the summary under it, and when the text block opens you get `[text]` with the answer.

**Ines:** Then I could hard-code `[thinking]` before the loop.

**Tomas:** That would mislabel some responses. The block is optional even with `"summarized"` set. Claude Opus 5.6 can skip thinking, as the other supported models can, and then the stream starts with text. Reading the type from the event handles both cases.

**Ines:** Next I want a follow-up turn. Can I join the printed strings and send those back as Claude's message?

**Tomas:** This loop only reads `delta.thinking` and `delta.text`. A thinking block also has a signature, and it arrives last. To continue the conversation, build the final message with the SDK's helper so that the signature is kept.

**Ines:** So the loop is for display, and the helper's message is for the next turn.

**Tomas:** Yes.